**`Bash` matcher and Monitor commands (Claude Code v2.1.314 or later)**

A `Bash` matcher on a `PreToolUse` or `PermissionRequest` hook also runs the hook on shell commands that Claude starts with the Monitor tool. This requires Claude Code v2.1.314 or later. `Bash|PowerShell`, `^Bash$` and `Bash.*` count as `Bash` matchers too. For a Monitor command, such a hook may deny it or have Claude Code ask you about it, but its `allow` decision and its `updatedInput` rewrite have no effect.